**Q: I'm running a planning session with the whole team and want something visual instead of a scoring spreadsheet. What does the roadmap-update skill have for that?**

Use the Value vs Effort Matrix. The roadmap-update skill in Anthropic's Product Management plugin recommends this 2x2 for visual prioritization in team planning sessions and for building shared understanding of tradeoffs. Its four quadrants each come with an instruction:

- **Quick wins** (high value, low effort) are done first.
- **Big bets** (high value, high effort) are worth the investment, but they need careful planning and proper scoping.
- **Fill-ins** (low value, low effort) are done when there is spare capacity.
- **Money pits** (low value, high effort) should not be done, and the skill says to remove them from the backlog.